**Q: Does the Abency plugin for Claude have anything for Canva? And what else is there besides posts, SEO and ads?**

It has two Canva tools. The tool list on Abency's Claude marketplace page includes `canva_list_designs` and `canva_export_design`, whose names refer to listing designs and exporting a design. Four more entries fall outside the groups for social posts, keywords, Google Search Console and ads: `get_brand`, `get_connections`, `get_work_order` and `hours_summary`. Abency is a plugin that connects Claude to a marketing agency so that all of its brands can be managed in natural language through one connection.